A startup building an in-editor writing assistant wants snappier replies from an Opus model and is comparing Claude Opus 5 with Claude Opus 5.5 on cost and setup work.

Fast mode exists for both, on different terms. On Claude Opus 5.5 it is priced at $8 / $40 and needs no beta flag. On Claude Opus 5 it is priced at $10 / $50 and is a research preview on the first-party Claude API, where Messages API requests must carry the beta `fast-mode-2026-02-01`. Opus 5.5 is cheaper on both figures and has one less thing to configure.

One of the startup's customers insists on Microsoft Foundry. Fast mode on Claude Opus 5.5 is offered there, but hosted on Azure only, and as a separate deployment named `claude-opus-5-5-fast`. That customer needs this deployment to get the faster option.